**Picking a model family for web or desktop work on the Claude API**

Five model families can click through pages and desktops from Python or TypeScript on the Claude API. Claude Opus contributes four versions (5.6, 5.5, 5 and 4.8). Claude Fable and Claude Mythos each contribute 5.2, 5.1 and 5, and Claude Sonnet contributes 5.6, 5.5 and 5. Claude Haiku appears once, as version 5.5. All 14 are reached through the Messages API under beta status, using the browser and computer use SDK toolsets.